An integration developer has been asked to review what a new connector exposes before her team adds it to Claude. She wants to see actual tool names and work out which system they point to.

The Infor plugin's page on the Claude marketplace has a Tools list, and every name on it begins with the prefix `M3_`. The same listing says the plugin connects Claude to Infor CloudSuites, starting with Infor M3. Six of the listed names are:

```
M3_APS370MI_LstRecByPO
M3_APS450MI_CheckLineTol
M3_ARS200MI_SearchInvoices
M3_CMS055MI_LstByCustomer
M3_CMS975MI_Search
M3_CPS100MI_SelTotalLoad
```

In these six, the prefix is followed by a code such as `ARS200MI` and then a final part such as `SearchInvoices`, joined by underscores. Some codes appear more than once on the list: `APS370MI` occurs in both `M3_APS370MI_LstRecByPO` and `M3_APS370MI_Search`.